**Why Claude may find a ticket but not edit it**

If Claude retrieves tickets from the issue tracker connected to your channel yet cannot update them, its account in that tracker may be set to read only. Were the account able to make changes, everybody in the channel could ask for a ticket update. The rule behind both cases applies to Claude Tag team connections: all channel members use the connection with whatever level of access Claude's account has been given in that tool.